**Prefilling the org-wide connector dialog**

An organization Owner who wants the org-wide custom connector dialog in Claude filled in ahead of time can use a link carrying the MCP server's display name and percent-encoded URL. For a server at `https://mcp.example.com/` named Example:

```text
https://claude.ai/admin-settings/connectors?modal=add-custom-connector&connectorName=Example&connectorUrl=https%3A%2F%2Fmcp.example.com%2F
```

The parameters match those of the custom connector install link at `/customize/connectors`. What changes is the location, `/admin-settings/connectors`, which is the admin path.